**`tools.custom` in the `anthropic_beta_agent` data source**

`tools.custom` is the nested schema for a custom tool entry in the `tools` list of `anthropic_beta_agent`. That data source belongs to Anthropic's Terraform provider (`anthropics/anthropic`, in public beta) and reads a Claude Managed Agents agent. The entry has four attributes, and all of them are read-only:

```
tools.custom
  description        (String)
  input_schema       (String)
  name               (String)
  permission_policy  (Attributes)
```

Three of the four are plain strings. Only `permission_policy` is a nested attributes object with a schema of its own.